# Design note: first messages and sandbox startup on Amazon Bedrock

**Context.** Our service creates Claude Managed Agents sessions through the beta endpoint `POST /anthropic/v1/sessions` and passes the opening prompt in `initial_events`. That array accepts only `user.message` events, 50 at most, and handles them in order. A null value counts as absent. Each message's `content` may combine `text`, `image` and `document` blocks. The sandbox is where the session's built-in tools run, and how its startup relates to the create call depends on the session's resources.

**Sessions with an `s3_mount` or `s3_object` resource.** A request carrying `initial_events` tries to start the sandbox but returns without waiting. The session is created even when the sandbox fails to start, so a successful response does not prove that the sandbox is up. Problems arrive as `session.error` events, which report a failed mount or copy, or a `working_directory` that cannot be created. They can report other causes too, so our handler needs a general branch. Messages that the session accepted from `initial_events` are kept when the sandbox does not start.

**Sessions with no S3 resource and no S3 skills folder.** Here a request with `initial_events` can wait for the sandbox, and it can fail if the sandbox does not start. The failure then shows up on the create call itself.

**Decisions.**

- For sessions with an S3 resource, watch `session.error` events after creation and never resend the accepted initial messages.
- For sessions with no S3 resource and no S3 skills folder, allow for a create call that blocks on startup and handle its failure.
- Check the event type and the count of 50 before sending.